**Q: My sync script for Claude Code's self-hosted Agent Proxy leaves the old secret file alone whenever a fetch fails. That's the safe choice, right?**

Only for some failures. The root script that copies secrets from another secret manager into files for the self-hosted Agent Proxy has to tell two cases apart.

When the failure means "try again later", such as a timeout, keep the last file. On any other failure, such as a deleted or disabled secret, remove the file so that a revoked secret stops being sent. A script that keeps the file on every error would let the proxy go on sending a secret you had revoked.

After the file is gone, the proxy refuses with HTTP 502 each request that needs the value it can't read.